**Review: a pull request creating an MCP Working Group**

A contributor has opened one pull request to form a hypothetical Model Context Protocol (MCP) Working Group (WG), a group type that produces SEPs (Specification Enhancement Proposals), implementations and code. The review checks it against SEP-2149 (Final, created 2025-01-15, a record of the design as accepted that omits later changes).

```text
Files added:
  docs/community/example/overview.mdx
  docs/community/example/charter.md

charter.md:
  Mission Statement
  We will talk about transports.
```

**Comment 1: separate the two files.** WG formation calls for a creation PR into `docs/community/<name>/overview.mdx` and a charter PR into `docs/community/<name>/charter.mdx`. CODEOWNERS gates both, with different approvers. Maintainers approve the creation PR. A single Core Maintainer approves the charter and should notify all Core Maintainers.

**Comment 2: fix the format and register the file.** Charters are MDX files, so this one should be `docs/community/example/charter.mdx`. It also has to be added to `docs/docs.json`, which the PR leaves untouched. Every WG and Interest Group must follow the template structure, and a copyable version is published at `docs/community/charter-template.mdx`.

**Comment 3: add Group Type.** The template's first section states whether the group is a Working Group or an Interest Group. It is missing here.

**Comment 4: rewrite the mission.** The Mission Statement runs 2-3 sentences and covers the problem space, the reason cross-cutting collaboration is needed and, for a WG, the concrete deliverables. Describing discussions and knowledge-sharing is what the template asks of an Interest Group.

**Comment 5: remaining conditions.** Formation requires a widely acknowledged concern that needs coordination, and the WG Lead must approve the initial member list.